Approval from the Primary Owner is what a HIPAA-ready Claude organization needs before it can be placed under a parent organization. With that approval, such an organization can enroll in centralized management, which Anthropic has made generally available on Enterprise plans on the web. As with any enrollment in the feature, the step can't be undone.